**Signs that resource reading works end to end**

An autocomplete list of available resources appears, the user picks one, its content is fetched with no further action, and that content is included in the prompt to Claude. Seeing this sequence in a CLI application after entering something like "What's in the @report.pdf document?" is the expected outcome. It serves as the test of MCP resource access, where a Model Context Protocol (MCP) client retrieves data that an MCP server exposes.